**The `HKCU` registry mechanism for Claude Code managed settings**

The `HKCU` registry mechanism delivers Claude Code managed settings, an organization's enforced policy, as a Windows `HKCU` registry value. Claude Code reads that value at startup and checks it for changes every 30 minutes. It is one of four delivery mechanisms, and the one to use on Windows when you can't write the machine-level `HKLM` key.